Budget review at a company that sells a test-fixing agent raises two questions about a proposed change. The change has the agent loop prompt Claude to check in after several silent tool calls. Will users really wait in silence less often, and will the bill grow?

Anthropic measured this pattern on Claude Opus 5.5. The reminder was a turn-scoped system message, meaning an instruction with `"clear_at": "next_user_message"` that lasts until the next user message. In that testing, it roughly halved the share of coding tasks that had a long silent stretch, and cost didn't change measurably.

The result is for Claude Opus 5.5 and for coding tasks, and it describes a reduction, so some silent stretches remained. On the Claude API the pattern uses the betas `thinking-display-updates-2026-08-18` and `mid-conversation-system-clear-at-2026-08-21`, with reminders capped at two or three if the turn stays quiet.